**`GIT_SSL_NO_VERIFY` behind a re-signing proxy**

`GIT_SSL_NO_VERIFY` is the git variable that turns certificate checks off, but it doesn't help a Claude Code self-hosted runner behind a re-signing proxy. On v2.1.283 or later, the runner's own clone through Anthropic-managed git checks certificates even when the variable is set. That clone fails until git trusts your certificate authority, either through the runner host's system certificate store or through a PEM file named in `GIT_SSL_CAINFO`. Self-hosted environments are in public beta on Team and Enterprise plans.